Tomás owns his agency's Claude organization and wants to bring every old design project into Claude on Friday afternoon in one go, planning to roll back if anyone complains.

"Move everything" transfers an organization's work from standalone Claude Design to Claude, but a move can't be undone. Tomás checks four things first:

- **Roles:** on Enterprise plans with custom roles, project owners' roles need the right permissions, starting with Artifacts.
- **Design systems:** this setting must be on for design systems to move.
- **Sharing:** he reviews Organization-wide sharing, which affects who can see the work on arrival.
- **People:** he warns his staff before starting.

The warning matters because everyone's standalone copies become read-only, including private ones. While the move runs, people also can't move several projects at once. The two settings are in Organization settings > Artifacts.